A ticketing startup wants one internally consistent file of fake venues, shows, and orders for load testing, about 220,000 tokens long. Generating it in pieces leaves orders pointing at shows that do not exist.

The Message Batches API can return up to 300k output tokens when the request carries the `output-300k-2026-03-24` beta header. This is a beta feature of batches, and it applies to these models:

- Claude Opus 5.5, Opus 5, Opus 4.8, Opus 4.7, Opus 4.6
- Claude Sonnet 5.5, Sonnet 5, Sonnet 4.6
- Claude Haiku 5.5

The startup's current model, Claude Fable 5.2, is not among them. Its stated maximum is 128K output tokens on the synchronous Messages API. For a single 220,000-token response, the developer picks a listed model, such as Claude Opus 5.5, and submits a batch with the header.